A single list of prospecting results should never hold both net-new companies and accounts already in the Common Room workspace. The former are `ProspectorCompany` records and the latter are `Organization` records, and Claude is instructed to keep them apart. In the Prospector usage guide of the partner-built Common Room plugin, hosted in anthropics/knowledge-work-plugins, this mistake appears among the common pitfalls as "Conflating object types".